**Q: I saved an effort level in Claude Code ages ago, but Opus 5.5 ignores it. Bug?**

It's intended. Claude Code 2.1.280 (September 22, 2026) changed how it treats a level saved before the `/effort` command became per-model: that old level stopped applying to newly released models such as Claude Opus 5.5. They start at their own default until you pick a level.

A related change in that release covered Opus 4.7, Opus 4.8 and Fable 5. These models stopped holding their launch-default effort over your own choices, namely `/effort` in `-p` or the Agent SDK, an `effortLevel` in project, managed or `--settings` settings, or a per-model level.